Changing a calendar through Claude needs a specific permission called send access. It applies to creating an event, updating or deleting one, sending an RSVP, and inviting or removing attendees. Separately, Claude can look up events and find times when the user and teammates are mutually available. Both sets of calendar features belong to Spark, the Claude marketplace plugin that connects Claude to a user's inbox.